**The `act` claim in a Claude Code self-hosted session token**

`act` is the RFC 8693 delegation-chain claim in the JWT that Claude Code sessions in self-hosted environments (public beta, Team and Enterprise plans) receive in `CLAUDE_CODE_SESSION_ACCESS_TOKEN`. It records the whole delegation path, beginning with the user or service identity that created the session, continuing down to the environment whose secret admitted the runner, and including the identity that created that secret. Because the creator is the outermost actor, `act.sub` names the creator directly.